After an outage that nothing flagged in time, an observability engineer wonders whether Claude could just keep an eye on that metric itself from now on, or write the missing rule straight into the monitoring system.

Anthropic's oncall-kit gives Claude neither job. Its role in detection is propose-and-tune only. Claude proposes starter rules for new services, and it surfaces coverage gaps and tuning from the post-incident loop, where triage asks "would a rule have caught this earlier?" and an alert-coverage report is produced.

Humans always install the rules into the real alerting tool. The kit's reason, stated in `templates/routines.md`, is that rules placed there "cannot die silently." The existing deterministic alerting remains the source of truth. The engineer takes the gap or tuning change that Claude proposes, reviews it, and enters it into the team's alerting tool herself.